**Briefing: can an MCP server rely on elicitation?**

*The feature.* Elicitation is the part of MCP (Model Context Protocol) that lets a server stop in the middle of a tool call to ask the user for structured input. The server sends no HTML and uses no iframe. The client renders the form natively, the user completes it, and the tool call picks up again.

*Host support.* The elicitation reference in the `build-mcp-server` skill, part of Anthropic's `mcp-server-dev` plugin, describes support as very recent and lists three hosts:

| Host | Status given by the skill |
|---|---|
| Claude Code | Supported since v2.1.76, in both `form` and `url` modes |
| Claude Desktop | Unconfirmed, likely not yet or very recent |
| claude.ai | Unknown |

Claude Code is the only one of the three with confirmed support.

*The risk.* According to the skill, the SDK throws `CapabilityNotSupported` if the client doesn't advertise elicitation, and it has no graceful degradation built in. The skill's instruction is firm: "You MUST check and have a fallback."

*Where the feature stops.* Even on a supporting host, elicitation does not suit every interaction. The skill tells builders to escalate to widgets, the inline chat UI made with its sibling skill `build-mcp-app`, when the data doesn't fit elicitation's schema constraints or the task calls for rich UI. Its examples are nested or complex data structures, lists of 100+ items that need scrolling or search, previews such as image thumbnails or a file tree shown before a choice, streaming content or progress that updates live, and custom layouts, charts or maps.